Speculative prompt caching is a pattern from the Claude Cookbook, published May 15, 2025, for applications built on the Claude API. It lowers time-to-first-token (TTFT), the delay between sending a request and receiving the first piece of the reply. The application warms the prompt cache, meaning it gets a large context stored ahead of the real request, while the user is still typing a question. Because cache creation runs in parallel with the typing, the time it takes is effectively hidden, and the submitted question is answered from a warm cache.